**Q: I blanked out `bootstrapUrl` in our Windows policy to switch to the Enterprise Admin Console, and now people just get regular Claude Desktop. What did I miss?**

Emptying a key isn't the same as removing it. When an empty `bootstrapUrl` is all that remains, Claude Desktop ignores the admin console and opens as standard Claude Desktop.

To migrate, remove the Claude Desktop configuration profile or registry policy, even if it holds nothing but bootstrap keys. Delete the keys outright; in the Windows registry, that means deleting the values. Look in both locations on Windows:

```
HKLM\SOFTWARE\Policies\Claude
HKCU\SOFTWARE\Policies\Claude
```

A profile can stay if it sets only app-behavior keys and `forceLoginOrgUUID`, and devices that need a network proxy keep the proxy keys.